**Connectors in Claude for finance work**

A connector gives Claude access to a tool the finance team already uses, the ledger being the main example. With it in place, Claude looks up the numbers it needs, and nobody has to export and upload them first. Inside each connected tool Claude acts through the user's own account, so its access is the same as that user's. When setting up, connect the ledger first, and after that the place where workbooks and templates are stored.